Claude Code's `/init` command, which analyzes a project and generates a CLAUDE.md context file, yields "a starting point, not a finished product," in the words of Anthropic's November 2025 guide. The generated file captures obvious patterns but may miss nuances specific to a workflow. The guide tells users to review what Claude produces and refine it according to the team's actual practices.